A developer on a legal-research tool retyped the deploy command from the Claude Console into a script and swapped in a different organization ID. **Test setup** now fails with "Anthropic could not assume the verify role".

The command sets up an Amazon S3 bucket as customer-owned storage for Enterprise Frontier Safeguards (EFS, in beta). It has to be run precisely as the **Connect storage** dialog displays it, so that the external ID and role names come out right.

For a changed organization ID, he reruns the dialog's command unmodified. Terraform may then halt because the organization ID changed, and its message tells him what to add to the command. With CloudFormation, he first compares names: if his stack's name differs from the one in the dialog's command, he doesn't simply rerun, and follows the checks for a changed `RoleDigest`. After the fix, he clicks **Test again**.